**Q: My CFO sees a big upfront bill for modernizing our old systems. How does Anthropic's Code Modernization Playbook describe the payoff?**

Anthropic's Code Modernization Playbook acknowledges the imbalance your CFO is reacting to: the costs of code modernization are often front-loaded and visible. Its argument is that the returns show up across several dimensions and compound over time. It names four of them: increased speed and scale of development, risk reduction, improved knowledge preservation, and financial gains. In the playbook's framing, the spending is concentrated early and easy to see, while the benefits in those four areas build on themselves as time goes on.